Despite its name, `plugin_version` inside a `claude_plugin_security_scan_completed` event does not hold a version ID. This event appears on the Compliance API Activity Feed when a content scan of a Claude Enterprise plugin ends with `status: completed`. No field of a plugin version returned by the Plugins API corresponds to that value, so it cannot serve as a key for joining the scan event to a version record.